A log of a Claude Managed Agents run might record what the agent wrote, which tool it used, why the session idled and what went wrong. In Go, with the Anthropic Go SDK's beta namespace, each answer is a field on the concrete event that an `AsAny()` type switch yields:

- The agent's words: `block.Text` for each block in `event.Content`, on `BetaManagedAgentsAgentMessageEvent`.
- The tool: `event.Name`, on `BetaManagedAgentsAgentToolUseEvent`.
- The reason for idling: `event.StopReason.Type`, on `BetaManagedAgentsSessionStatusIdleEvent`.
- The error text: `event.Error.Message`, on `BetaManagedAgentsSessionErrorEvent`.

```go
switch event := stream.Current().AsAny().(type) {
case anthropic.BetaManagedAgentsAgentToolUseEvent:
    fmt.Printf("\n[Using tool: %s]\n", event.Name)
}
```